Teachers paste most of a textbook into a quiz builder running on Claude Haiku 4.5 and ask for a large question bank. Sometimes the final chapters get no questions, yet the Claude API returned no error, and the developer cannot tell finished output from interrupted output.

The response's stop reason settles it. This value means that generation reached the model's context window limit and ended there:

```
stop_reason: "model_context_window_exceeded"
```

The context window holds the input and the new output together, so a huge textbook leaves little room for questions. On Claude 4.5 models and newer, including Claude Haiku 4.5, this is the default: a request whose input tokens plus `max_tokens` exceed the window is accepted. Models earlier than Claude 4.5 return a validation error for such a request unless it carries the `model-context-window-exceeded-2025-08-26` beta header.